**Can the steps be listed in advance?**

After a single Messages API request has proved insufficient, a developer asks whether every step of the task can be written out before the first support ticket or other input shows up. Some tasks fail this check, such as one where the contents of a customer's order determine what Claude examines afterward. Tasks that pass it divide neatly into fixed steps, and the build suited to them on Claude Platform is a workflow, with code sending each request in order.